Sending AI policy gap findings to people outside the privilege circle can waive privilege on the assessments beneath them, so a sweep report should be distributed deliberately. The report takes on the privilege/confidentiality status of its inputs, which are AI Impact Assessments, triage results and vendor AI reviews. This caution is written into the sweep report template used by policy-monitor, a skill of the ai-governance-legal plugin in the GitHub repository anthropics/claude-for-legal.